**A colleague told me Claude for Legal connectors have to be strictly read-only, so our "file document" tool is out. Is that the rule?**

Not quite. The connector guide for Anthropic's Claude for Legal plugins, CONNECTORS.md in the anthropics/claude-for-legal repository, asks for read-heavy tools, which it illustrates with search, fetch and list. Read-heavy does not exclude writing. Write tools, such as create, send or file, are covered by a condition: they need an explicit confirmation prompt on the client side, and the connector's tool descriptions should say so. Your MCP server can include a filing tool under those terms, as long as its description states that the action needs explicit client-side confirmation and the bulk of the tools remain oriented toward reading.